A retired postal worker who belongs to Function, the lab testing service, likes to know what he is adding before he clicks anything. He wants a plain inventory of what comes with Function Health if he adds it to Claude. The Function Health listing on the Claude marketplace, at claude.com/marketplace/plugins/function, names exactly three tools under its Tools heading. The first is Health Summary, the second is Biomarkers, and the third is a single entry called Health Action Plan / Meal Plan. Alongside these names, the listing says that Function members can securely view lab test results, ask health questions, and get nutrition plans. Once he has read the three tool names, he can select Add to Claude on the same page.